Destroying `anthropic_beta_claude_tag_slack_channel`, the Terraform resource that declares a Slack channel's Claude Tag settings, removes that channel from Claude Tag. The removal has no undo. It deletes the channel's settings, its sessions, its memory and other Claude Tag data. How the channel was first set up makes no difference: a channel that Terraform didn't set up loses the same data. To stop managing a channel and keep it, use a `removed` block with `destroy = false`. The resource calls the Claude Tag API, in beta and offered only to Claude Enterprise organizations.